Counsel at a payments startup receives a vendor contract under which the vendor will handle consumers' account data. He needs to know which terms the contract must carry beyond the usual privacy language.

The dpa-review skill, part of the privacy-legal plugin in Anthropic's claude-for-legal repository, treats financial account data and consumers' "nonpublic personal information" (NPI) as falling under GLBA / Reg P. It says such a Data Processing Agreement needs four things:

1. An NPI-sharing restriction consistent with 15 U.S.C. § 6802(a)-(c) and Reg P, meaning no sharing for marketing to non-affiliated third parties without opt-out / opt-in.
2. Safeguards language aligned with the Safeguards Rule (16 C.F.R. Part 314).
3. Incident notification that reaches FTC/OCC timing where applicable.
4. A clean carve-out, so that a CCPA § 1798.145(e) exemption doesn't accidentally waive GLBA-level obligations.

The plugin's output is a draft for his review, not a legal conclusion.